**Keeping an unsupervised Claude Code run contained**

Before leaving a task to run alone, decide how far it can reach and what will bring it to a halt. For reach, Claude Code runs can be confined to a single branch they may push to, a worktree, or a container or VM, and constrained by permission rules or `dontAsk` mode. For the halt, cap the turns or the spending: use a spend limit, or, on a run started with `claude -p`, add `--max-budget-usd` or `--max-turns`.